A tabletop game companion keeps long campaign chats cached between turns. Its developer worries that when Claude declines a turn and the app resends it to a backup model, she will pay to write the whole campaign history to the cache again.

Client-side fallback addresses this cost. It is a beta SDK middleware for the Messages API, code that runs around each request, and it retries a refused request on the next model in her list. During the retry it redeems fallback credit for her, so the cached conversation isn't billed as a second cache write. She writes no redemption code.

In Python she adds `BetaRefusalFallbackMiddleware([{"model": "claude-opus-4-8"}])` to the client's `middleware` list and calls `client.beta.messages.create`. The retry is still a separate request, charged at the fallback model's prices. Someone calling the API over HTTP would write the retry personally and use fallback credit there.